On Docker Compose or Kubernetes, a variable such as `CMA_CONSOLE__TIMEZONE` is the wrong way to configure the session checks of self-hosted Claude Managed Agents. Edit the server's settings file instead, then apply the change. A dotted name describes nesting there: `console.timezone` means `timezone` one level below `console`, and it joins any `console` section that the file already has. For Kubernetes, the location is `config` within your existing `server` block. These rules hold for the risk detection settings, including `risk_detection.serve` and `risk_detection.retention_age`.